A logistics company's invoice reconciler logs an unfamiliar stop reason one morning, and the on-call engineer assumes that the whole job has died, background work included.

The reconciler is a Claude Managed Agents (beta) session, and the event was `session.status_idle` with stop reason `retries_exhausted`. That reason means the agent's turn failed on an error. Either the retries ran out, or the error is one that can't be retried, such as a billing failure, so the name doesn't always imply that several attempts were made.

The failure concerns the agent's turn. A workflow run, the background execution of a program that the agent wrote to run many agents, might still be running when this idle comes. The engineer should compare the `workflow_run.created` events against the `workflow_run.status_ended` events to see which runs remain open before marking the job as lost.